**Q: What does section 8.3.4 of the anthropics/healthcare clinical trial protocol template ask me to write about tracking side effects over time?**

Section 8.3.4, "Time Period and Frequency for Event Assessment and Follow-Up," asks you to describe how adverse events (AEs) and serious adverse events (SAEs) will be identified and followed until they are resolved or considered stable. The template, an asset of the clinical-trial-protocol skill in Anthropic's anthropics/healthcare repository, wants recording and follow-up procedures, including the assessment tools used to monitor AEs, that are consistent with Section 8.2 (Safety and Other Assessments). You also state how long follow-up lasts after events appear; the template's examples are 1 week and 2 months.